Launch day was busy at a furniture marketplace. An admin added the company's own encryption key to Claude Enterprise in the morning, and a backend developer attached a pricing-rules file to a project that afternoon. A week later, searching for a phrase from that file returns nothing, and he starts keeping a list of file locations in a notes app.

The timing is a likely cause. In a Claude Enterprise organization with a customer-managed encryption key (CMEK), content added on the day the key is added might be missing from search until it's next updated. The key takes effect up to a day after it is added.

He can update the file. Chats and project files updated after the key takes effect are indexed under the organization's key. Other content that colleagues added on launch day might have the same gap until its next update.